**`specification/` directories in official MCP extension repositories**

In an official Model Context Protocol (MCP) extension repository, the directory that holds an extension's specification shows its lifecycle stage:

```
specification/experimental/
specification/beta/
specification/stable/
specification/archived/
```

The first three match the Experimental, Beta and Stable stages. `specification/archived/` receives extensions that were promoted to the core specification or have ended. Repositories that predate the lifecycle are still moving to this layout, so the tables on the MCP Extensions Overview page are the reference for each extension's current stage.